# Code review: EFS onboarding script for Amazon Bedrock (Anthropic Python SDK)

This script onboards an end customer to Enterprise Frontier Safeguards (EFS) for a platform that serves Claude through Amazon Bedrock. It creates a user profile, which identifies the customer to Anthropic, and links it to a Bedrock project.

```python
client = anthropic.Anthropic()

profile = client.beta.user_profiles.create(
    name="Example Co",
    policy_attestations={
        "efs_edc_20261119": {"type": "list", "eligibility_list_id": list_id},
    },
    betas=["platform-efs-attestation-2026-11-05"],
)

link = client.post(
    f"/v1/user_profiles/{profile.id}/providers/aws/bedrock_workspaces",
    cast_to=object,
    body={
        "workspace_arn": SHARED_PROJECT_ARN,
        "application_token": os.environ["APPLICATION_TOKEN"],
    },
    options={
        "headers": {"anthropic-beta": "user-profiles-bedrock-workspaces-2026-10-21"},
    },
)
```

**Approved: profile creation.** The `create` call attests that the customer is on Anthropic's eligibility list, whose `elst_` ID is in `list_id`, and names the attestation beta. Please also store the returned `uprof_` ID.

**Blocking: no wait for approval.** The script links straight after creating the profile, but Anthropic must approve the profile first. Call `client.user_profiles.retrieve(profile.id)` and proceed only when `programs.efs.status` reads `active`. Ports to C# or Go should read `Programs.Efs.Status`.

**Blocking: shared project.** `SHARED_PROJECT_ARN` points several customers at one project. Projects and user profiles are never reused across end customers. After approval, create a dedicated project and keep its ID and ARN:

```bash
aws bedrock create-project \
  --name example-co \
  --data-retention mode=aws_review \
  --region us-east-1
```

Pass that ARN as `workspace_arn`, with a new application token for that project.

**Approved: `client.post`.** The SDK offers no method for the linking endpoint, so a custom request with `cast_to=object` and the beta header in `options` is correct. Run it with an Organization Admin's credential.